"Can I use only the ready-made ones, or ours too?" A developer at a catering company is setting up a menu-proposal agent in the browser. A colleague has already added the company's own packaged know-how on portion planning to the organization's shared collection, and the developer suspects he will have to paste its contents into the prompt.

He can attach it as it is. The Claude Console's builder for Claude Managed Agents has a **Skills** field, which accepts two kinds of skill: Anthropic skills and custom skills. Skills are attached from the organization's library, so he picks the colleague's custom skill there, separately from the system prompt.

The Console agent builder is in beta on every model, and Managed Agents is in beta on the Claude API and Claude Platform on AWS.